**Q: Overnight coding runs on Claude Sonnet 5.5 at `medium` effort sometimes stall on "shall I continue?" with nobody awake to reply. Ideas?**

At `low` and `medium` effort, Claude Sonnet 5.5 sometimes pauses agentic coding to confirm a plan, ask something it could answer itself, or ask whether to continue a multipart task. Try higher effort first. Otherwise, add this to the system prompt:

```text
Keep working until everything the user asked for is done, and only stop to ask when you can't go on without the user or before a risky step.

When the work the user asked for is done and checked, stop and report. Don't add features, tests, files, docs, or refactors that weren't asked for. If you think one would help, mention it at the end instead of doing it.
```

Sessions then run longer and cost more. Keep your own rules on risky or irreversible actions in the system prompt, because this text doesn't replace them.